Sofia, a freelance developer, saw a Claude Code turn end with an error even though her traffic logs showed the last request returning a success status. She expected that a success would mean an answer, or at least more attempts.

Her case matches a specific stopping rule. A streaming request failed, Claude Code retried it without streaming, and the reply to that retry had a success status while its body held no Claude API message. A good status code with no usable message gives Claude Code nothing to continue from.

Although Claude Code retries transient failures up to 10 times, this failure is on the list it does not retry. The turn ends with the error about the missing Claude API message in the body, which explains why Sofia saw no further attempts after the non-streaming one.